**Which new files appear in the sandbox right away**

A teaching assistant preparing Windows lab exercises installs a package into a tool's existing directory and also creates a brand-new folder of helper programs in his profile. He asks which of the two his sandboxed scripts will be able to read.

Under the profile read grant of the Anthropic Sandbox Runtime (Windows alpha), which makes a list of profile directories readable to sandboxed commands, the answer depends on the directory. Items created inside a directory that was granted whole, with one inheriting entry, are readable at once. A new directory that the list does not name is never readable through the grant.

To use the helper folder, he can name it in `filesystem.allowRead` for one session, or add it to the grant for every session:

```
srt-win profile grant --include <path>
```